# Lab exercise: two Claude Code terminals, two models

The goal is to run Opus on a difficult change in one terminal while Sonnet handles small fixes in another, both on the Anthropic API.

**Step 1.** Give yourself a standing default by putting `model` at the top level of your settings file:

```json
{
    "permissions": {
        "allow": ["Bash(npm run lint)"]
    },
    "model": "opus"
}
```

**Step 2.** Launch each terminal with its own flag:

```bash
# terminal 1
claude --model opus

# terminal 2
claude --model sonnet
```

The `--model` flag, like the `ANTHROPIC_MODEL` environment variable, applies only to the session launched with it. That makes it the right tool for simultaneous terminals, rather than switching with `/model`, which also writes your default for new sessions.

**Step 3.** In terminal 2, open `/model` and compare rows. Prices are visible because Claude Code is talking to the Anthropic API; they would also appear through an LLM gateway that proxies it. On Amazon Bedrock or another third-party provider, or on the Claude apps gateway, the rows would have none. The figure is a display label with no effect on selection or billing.

**Step 4.** Still in terminal 2, press `s` on the Opus row to switch for this session only, then ask Claude to delegate a test run. If the subagent it starts inherits the main conversation's model, that work runs on Opus, because the subagent's model is resolved from the session's model at start time. To hold a custom subagent on a smaller model regardless of such switches, set `model` in its definition.